**I'm building a little browser for my agent's memory store, and I'd like to show just one part of it at a time. What does the list call return, and can I narrow it down?**

In Claude Managed Agents (beta), you list a store's contents with ListMemories:

```
GET /v1/memory_stores/{memory_store_id}/memories
```

The results can be of two types, `Memory` or `MemoryPrefix`. A memory is an individual text document stored at a `path`, but not every returned item is one, so your browser needs to handle both types.

Two filters narrow the results: `path_prefix` and `depth`. For showing one part of the store, `path_prefix` filters on the start of the path. Raw HTTP calls need the `anthropic-beta: agent-memory-2026-07-22` header, which the SDK sets automatically on `client.beta.memory_stores.*` calls.